After a week of long-haul driving, Priya cannot remember whether an order she placed on her crypto exchange went through or what her balance is now. Before connecting Claude to the account, she wants to see which tools deal with her own data.

If she trades on the Gemini digital-asset exchange, the relevant plugin is Gemini MCP, found in the Claude plugin marketplace on claude.com. Its account tools include these five:

```
gemini_list_balances
gemini_list_derivative_positions
gemini_list_orders
gemini_get_order_status
gemini_list_trades
```

They sit alongside `gemini_auth_status`, the tool named for authentication status. The listing describes the account data as including balances, positions, open and historical orders, account summaries and the user's trades. Priya's two questions line up with the names `gemini_get_order_status` and `gemini_list_balances`. Access to this data is read-only, and the listing says the server never stores credentials or moves funds.